A platform engineer at a video-captioning company routes all outbound Claude traffic through an internal gateway. He wants the gateway's dashboard to label each URL path with its data handling status, and he needs to know which paths belong to the agent feature that his team uses.

For Claude Managed Agents, in beta on the Claude API and Claude Platform on AWS, the data handling status applies to three endpoints:

```text
/v1/agents
/v1/sessions
/v1/environments
```

All three take the same label. They are not eligible for zero data retention (ZDR), apart from self-hosted Managed Agents under Legacy ZDR, and they are not eligible for HIPAA. His team runs self-hosted workers, which execute session tool calls on company machines, so the ZDR exception matters only if Legacy ZDR applies to them. The HIPAA label stays "not eligible" for every Managed Agents sub-feature.